The `if` field is a conditional setting for Claude Code hooks, added in version 2.1.85 (March 26, 2026). Its value is written in permission rule syntax and filters when the hook runs. The example below limits a hook to Bash tool calls that match `git *`. The field was introduced to reduce process spawning overhead.

```json
"if": "Bash(git *)"
```